**Annotated trace: three Python SDK calls, from dream to new session**

This walkthrough follows a script that finishes a dream and puts its result to use. In Claude Managed Agents, a dream (research preview) is a job that rebuilds an agent's memory store from past sessions. Here `client` is the Python SDK client.

```python
dream = client.beta.dreams.create(            # call 1
    inputs=[
        {"type": "memory_store", "memory_store_id": store_id},
        {"type": "sessions", "session_ids": [session_a, session_b]},
    ],
    model="claude-sonnet-5-6",
)

dream = client.beta.dreams.retrieve(dream.id)  # call 2, repeated until the dream ends

output_store_id = next(
    output.memory_store_id for output in dream.outputs if output.type == "memory_store"
)
session = client.beta.sessions.create(         # call 3
    agent=agent_id,
    environment_id=environment_id,
    resources=[{"type": "memory_store", "memory_store_id": output_store_id}],
)
```

No header appears in the script, because the SDK attaches the appropriate beta header to each request.

**Call 1** goes to a dream endpoint, which demands `dreaming-2026-04-21`. Sending `managed-agents-2026-04-01` by itself would not unlock it. Creation is also where the research preview's default rate limits apply, and a team that outgrows them asks for more at support.claude.com.

**Call 2** is another dream endpoint and needs the same dreaming header. The returned resource includes `usage` (`Usage` in the C# and Go SDKs), which gives the exact token totals. The bill is those tokens at Claude Sonnet 5.6's standard API rates, since that is the model this dream selected.

**Call 3** should run once the status is `completed`. It is a session call, so its header is `managed-agents-2026-04-01`.

Had the script also reviewed or deleted the output store, that memory store call would have used a third header, `agent-memory-2026-07-22`.